**`BetaExternalStorageFailedCheck` (Claude API, beta)**

`BetaExternalStorageFailedCheck` is an object in the Claude API's External Storage beta. It describes one check that the verification of an External Storage failed, where External Storage means a bucket registered from the organization's own cloud account. The object has three fields:

```
check    name of the check that failed
message  what failed and how to fix it, in plain words
role     part of the access grant that the check is about
```